**Q: A colleague told me Claude only reads SKILL.md and REFERENCE.md in a custom skill, so my EXAMPLES.md will be ignored. True?**

That's mistaken. A custom Claude skill can have any number of markdown files in its top-level folder. According to the Claude Cookbook notebook "Building Custom Skills for Claude" (published October 15, 2025), all `.md` files in the root directory are available to Claude when the skill is loaded, including your `EXAMPLES.md`. A layout like this is valid:

```
skill_name/
├── SKILL.md            # main instructions (required)
├── REFERENCE.md        # API reference
├── EXAMPLES.md         # usage examples
├── TROUBLESHOOTING.md  # common issues
└── CHANGELOG.md        # version history
```

Only `SKILL.md` is required. The other four are optional, and splitting content this way helps organize complex documentation.